**Why the sign-in page can't go behind the tunnel**

Placing every OAuth URL on a tunnel hostname breaks sign-in for a tunneled MCP server in Claude Enterprise, because such a hostname, like `auth.abc123.tunnel.anthropic.com`, takes connections only from Claude. Two callers are involved. Claude requests the metadata, the token endpoint and, where one is used, the dynamic client registration endpoint; a public address or a tunnel hostname works for these. The member's browser makes the remaining call, to the authorization endpoint, so that one belongs on the public internet or on a corporate network the device is connected to.